In Anthropic's small-business plugin, `tax-prep` is the skill that prepares tax materials for review by an accountant, and it begins by making sure the books are closed. One of its rules for Claude reads: "Do not re-close a month that is already closed. Verify it and move on." A month counts as closed when it is reconciled, has no open flagged items, and has had its packet produced.